Miscoded expenses and unmatched settlements all carry into a cash forecast made from raw books, whereas forecasting after reconciliation gives real payment-timing history and a correct fixed-cost floor. Anthropic's small-business plugin has Claude tell the owner so, with a sample line: "This forecast is built on April's closed books, so the collection timing and cost floor reflect reconciled numbers — not the raw register." This is the reasoning behind the close-then-forecast order of the close-month skill.